The Usage page in the Claude Console may show no data right after your first API call to Claude Models on Google Cloud (Anthropic managed), the Anthropic-run Claude API reached through a Google Cloud project. Usage data can take a few minutes to appear in the Claude Console, so wait briefly and then look at the page again.